# Worked Example: Finishing a Task 2 Model for an Industrial Manufacturer

Suppose an analyst asks Claude to model a hypothetical industrial manufacturer using Task 2 (Financial Modeling) of the initiating-coverage skill from Anthropic's anthropics/financial-services repository.

**Sector considerations.** For manufacturing and industrial companies, the skill lists five special considerations: production capacity utilization, raw material costs and pricing, a gross margin bridge covering volume, price, mix and cost, models heavy in capital expenditure (CapEx), and working capital cycles.

**Documenting the inputs.** Under the documentation standards, an assumption about raw material cost goes in a blue text cell with a comment that gives its rationale. The origin of the underlying data is noted in a cell comment or in a notes section inside the tab. If the margin bridge involves complex calculations, comments explain them, and the model describes its methodology.

**Testing.** Step 9, the Quality Check, is a 10-item checklist of model integrity. In its first five items, Claude spot-checks formulas, then changes an assumption, such as the raw material cost, to see that the model updates correctly. It tests switching among the scenarios, which are Bull, Base and Bear. It verifies the blue/black/green color coding, which separates inputs, formulas and links to other sheets. It then checks that the balance sheet balances for all years.

**Downstream use.** The finished model supplies discounted cash flow (DCF) inputs and projected financials to Task 3 (Valuation). Task 4 (Charts) uses its data for revenue trends, margin charts and scenario comparisons, and Task 5 (Report Assembly) uses its financial data for tables and analysis in the report.